Two agents at a wedding-planning company share notes on each venue, and both can update them. Before launch, the developer wants to know what happens when their updates overlap and at what moment a winner is picked.

The notes are a memory store attached with `access: "read_write"` in Claude Managed Agents self-hosted sandboxes (beta). A conflict is a memory that changed both in the store and in the sandbox since the previous sync, and a deletion counts as a change. The worker, which downloads the store and syncs changes back, resolves it at the next sync:

| In the store | In the sandbox | Result |
| --- | --- | --- |
| Changed | Changed | The store's version overwrites the file. |
| Changed | Deleted | The store's version is written back. |
| Deleted | Changed | The memory is recreated from the file. |

In the first two cases the agent's work is lost, and the agent is not told.